A warehouse-scheduling agent on Claude Fable 5.2 has an error handler for rejected requests that nobody has ever seen fire. Its developer wants to trigger the failure on purpose, and also to see the gentler outcome.

Preserved thinking gives an edited history one of two results: the reasoning after the edit is lost (`drop_block`) or the request fails (`error`). The self-test of the Python probe `drop_block_probe.py` shows either one on the Claude API:

```text
python3 shared/preserved-thinking-migration/drop_block_probe.py --self-test --model <the target model id> --yes
python3 shared/preserved-thinking-migration/drop_block_probe.py --self-test --model <the target model id> --yes --mode error
```

In the first run, the replay with an edited first user message reports a dropped thinking block. With `--mode error`, that replay returns the 400 instead. Each run sends three billed requests with the `thinking-binding-controls-2026-08-01` beta, so it needs approval and a test key. The probe does not cover Amazon Bedrock or Vertex AI captures.